**Should I strip comments and docstrings from my Agent Skill's scripts to save tokens?**

There's no need. When Claude runs a script bundled in an Agent Skill, the script's source code never enters the context window, comments included. Claude executes the file through bash and receives only what it outputs.

Take `validate_form.py`. However long the file is, what comes back to Claude is its result, such as "Validation passed" or a specific error message, and that output is the only part that consumes tokens. If you want to economize, look at how much the script prints, not at how many lines it contains. Reference files behave differently: a Markdown guide or schema does load into context once Claude reads it.